A podcast producer who codes wants her Windows recording tool to get each guest's voice on its own track, plus one combined track for quick editing. She asks how to receive the unprocessed sound from a call in both forms.

The Zoom Video SDK's event class, `IZoomVideoSDKDelegate`, has three raw audio callbacks, all delivering an `AudioRawData*`. The Windows reference in the Zoom plugin for Claude (anthropics/knowledge-work-plugins) describes them this way: the mixed callback carries audio from all participants together, the one-way callback carries audio from a specific user and also says which user, and the shared callback carries shared audio.

```cpp
void onMixedAudioRawDataReceived(AudioRawData* data) override {}
void onOneWayAudioRawDataReceived(AudioRawData* data,
                                  IZoomVideoSDKUser* user) override {}
void onSharedAudioRawDataReceived(AudioRawData* data) override {}
```

Her per-guest tracks come from `onOneWayAudioRawDataReceived`, sorted by `user`, and her combined track comes from `onMixedAudioRawDataReceived`.